A graduate student writes a quick script for her thesis research. It extracts all the text from a company's financial report, attaches her question, and sends everything to Claude in one prompt. The script behaves well on short reports, but she is about to run it on one with hundreds of pages.

Her script uses the straightforward approach of putting the whole document directly into the prompt along with the question. Its first weakness is size. Claude has a hard limit on how much text it can process, so a long enough document might not fit.

The alternative is Retrieval Augmented Generation (RAG). With RAG, she would split the report into smaller pieces, called chunks, ahead of time. For each question, her script would find the relevant chunks and send Claude only those, leaving the rest of the report out of the prompt.